**Worked example: rebuilding a settings screen from screenshots with Claude Opus 5**

Three screenshots of a settings screen arrive with a request to reproduce it as a working frontend spanning several files. The task draws on two strengths of Claude Opus 5: UI and frontend visual replication, and difficult coding such as multifile features and end-to-end feature work.

**Step 1: hand over the full specification.** The developer puts the screenshots, the required behavior, and the file layout in the first message. Claude Opus 5 does its best coding when it has the complete task specification up front and is left to run, and it finishes tasks instead of leaving stubs or placeholders.

**Step 2: reconsider old image hints.** The team's prompt still holds vision workarounds written for a prior model. The developer tests with and without them, since Claude Opus 5 might not need them.

**Step 3: supply tools.** The agent gets tools to crop images, analyze them iteratively, and visually verify its work. Vision performance on Claude Opus 5 is strongest under those conditions, and for vision tasks tool use is a more cost-effective lever than thinking alone.

**Step 4: set the narration.** During agentic work Claude Opus 5 tends to announce what it is about to do, and its messages often run longer than prior models' did. Many crop-and-compare rounds could mean many announcements, so the prompt describes the cadence:

```text
Before your first tool call, say in one sentence what you're about to do.
While working, give a brief update only when you find something important
or change direction.
```

The developer also asks that the final message lead with the outcome and put supporting detail after it.